An agency may want guidance on how to set up its Claude for Government deployment, or on how to manage that deployment once it exists. Anthropic directs readers with either question to the Claude for Government documentation. The Claude Help Center article about reaching Anthropic Support as a Claude for Government admin points to that documentation for deployment setup and management.